**If CLIA doesn't apply to our trial's labs, can we just skip mentioning it in a protocol built on the anthropics/healthcare template?**

No. In Section 8.2, Safety and Other Assessments, the template in the clinical-trial-protocol skill says compliance with the Clinical Laboratory Improvement Amendments (CLIA) of 1988 should be addressed as part of the laboratory evaluations. When such compliance is not required, the protocol should include a brief discussion explaining why. The laboratory discussion has another item as well: whether any laboratory tests that will be used, such as diagnostics, are being developed concurrently or are commercially available.